Safety evaluations and deployment decisions for Claude Opus 5 are written up in a single document. If a colleague reviewing an application built on `claude-opus-5` asks where to read about the model's safety evaluation, the link to send is https://www.anthropic.com/claude-opus-5-system-card. Note the domain: it is anthropic.com, not platform.claude.com. The document found there is called the Claude Opus 5 system card.